**What Claude Desktop puts on an SSH host, and where the copies come from**

Before an SSH remote session can run, Claude Desktop has to put software on the remote host. Two programs go there: one is the remote server, and the other is the Claude Code engine. An administrator who wants both to ship inside the app itself can deploy Claude Desktop on third-party (3P) with the offline installer. That package holds the Linux builds of the two programs, though it has none for hosts running macOS or Windows.